Leaving stored messages unedited after your own summary or cut is possible on the Claude API, even though the thinking in the kept turns fails the prefix check on models with preserved thinking, such as Claude Opus 5.6. The API can discard the failing blocks for you, so long as each request containing those turns asks for it; asking once is not enough. The model still goes without that thinking, and output token use may grow. The request option is `prefix_mismatch_behavior` set to `"drop_block"`, under `thinking.block_binding`, with beta header `thinking-binding-controls-2026-08-01`.